`claude_code_self_hosted_orchestrator_spawn_hooks_total{result}` is the cumulative count of `spawn-runner` hook outcomes in the Claude Code self-hosted orchestrator, the process that starts runners as sessions queue. The `result` label is `ok`, `retryable`, or `non_retryable`. It counts the orchestrator's hook invocations, not the session children that runners spawn, so it isn't comparable to `claude_code_self_hosted_runner_sessions_started_total`. Capacity above one, warm pools, and runners spawned again for the same session all make the two numbers diverge. Self-hosted environments are in public beta on Team and Enterprise plans.